**`ant beta:sessions create`: bare ID into a variable, without jq?**

The `ant` CLI does this extraction itself. Its `--transform` flag picks fields out of the response with a GJSON path, and `--transform id -r` prints the bare ID. For a Claude Managed Agents session, with the agent ID and environment ID already in shell variables:

```sh
SID=$(ant beta:sessions create --agent "$AGENT_ID" --environment-id "$ENV_ID" --title "Task" --transform id -r)
```

Watch the flag names: the agent goes in `--agent`, the environment in `--environment-id`. The `beta:` prefix in the subcommand makes the CLI set the right `anthropic-beta` header, so you don't add one. `$SID` is then ready for the `--session-id` flag of the event commands, such as `ant beta:sessions:events send`.